**Q: I'm new to all this. If I use Anthropic's productivity plugin for my to-dos, where do they actually go, and do I have to learn a special syntax to add one?**

Your tasks go into a markdown task list named `TASKS.md`. The productivity plugin, from Anthropic's knowledge-work-plugins repository, has Claude read that file, write to it and execute against it.

You add tasks in natural language. In the README's example, the user writes one sentence about reviewing a budget proposal for Sarah by Friday, drafting the Q2 roadmap after syncing with Greg, and following up on the Platform team's API spec, and Claude adds all three to `TASKS.md` with context. Beyond recording items, the README says Claude tracks their status, triages stale ones and syncs with external tools.